`change.md`, `change.patch` and the snapshot pairs `<name>.before.<ext>` and `<name>.<ext>` are the non-baseline files of an eval built with `/claude-api build-eval` for a Claude app. They matter as soon as a `v1/` variant directory is added, whether by hand or by `/claude-api hillclimb`. Leaving them out raises no error. The report still builds, and its Harness Changes panel is quietly empty.